Priya, a backend developer, opened a pull request before lunch and sees no comments from Claude on her diff. She is tempted to close it and open a new one to nudge things along.

Her repository uses Code Review, the Claude Code feature in which Claude reviews pull requests, and the first place to look when a review seems missing is the check run named **Claude Code Review** on the pull request. Its title reports how far the review got. If the title reads **Code review queued...**, or **Code review in progress...**, the review is waiting to start or is running. Priya has nothing to fix in that case. She leaves the pull request as it is and waits for the title to change, then reads the new title to decide whether any action is needed.